Matching a VPN log entry in Splunk, Datadog, Microsoft Sentinel, Cribl or a similar SIEM (security information and event management) tool to a Compliance API activity is a job for `actor.ip_address`, which also joins network and endpoint logs. For device and endpoint inventory, or for the requesting client app, use `actor.user_agent`. Any source can be lined up by time window through `created_at`. The IP address and user agent are absent on certain actor types, `scim_directory_sync_actor` and `anthropic_actor` among them, so check `actor.type` before reading either.